# Two meanings of `source` in the `anthropic_skill` data source

The `anthropic_skill` data source belongs to the Anthropic Terraform provider (`anthropics/anthropic`), which is in public beta and may have breaking changes. It reads a skill, and the name `source` appears twice in its schema, once as an input and once as an output.

The input sits inside `find_one_by`, one of the data source's two optional arguments; the other is `skill_id`, the skill's unique identifier. The output is one of six read-only attributes, alongside `created_at`, `display_name`, `id`, `latest_version_id` and `updated_at`.

| | `find_one_by.source` | top-level `source` |
|---|---|---|
| Role | Optional filter | Read-only result |
| Shape | String | Nested object with a String `type` |
| Purpose | Limits which skills are returned | Says where the Skill comes from |
| Documented values | `"custom"`, `"anthropic"` | `"custom"`, `"anthropic"`, `"anthropic_example"`, `"plugin"` |

As a filter, `"custom"` restricts the lookup to skills that users created, and `"anthropic"` restricts it to skills that Anthropic created.

As a result, `type` has four possible values. A `"custom"` Skill was authored by the platform user and is private to their workspace. An `"anthropic"` Skill is published by Anthropic, shared and read-only. The value `"anthropic_example"` marks a sample Skill that Anthropic published, and `"plugin"` marks one resolved from an installed plugin.

The shapes differ too: the filter is set directly to a string, whereas the reported origin is found one level down, in `source.type`.